The Litera connector for Claude is intended for current Litera customers, and its listing names three requirements. A user needs a Litera Platform account. The firm's tenant administrator must have enabled the connector and granted entitlements. Onboarding must also be completed. Particular features carry further conditions: comparisons need a Practice of Law Pro or Advanced license, and the Foundation tools need the matching Litera Foundation products.